Priya has just joined a small logistics startup, and the engineer before her left no record of which reusable skills had been added to the team's Claude setup. She wants an inventory she can pull from a script instead of asking around in chat.

The Claude API has an endpoint for this: List Skills, called with `GET /v1/skills`. It sits in the beta section of the Claude API reference. The response is paginated, so she gets a batch of skills in `data` and a `next_page` token for requesting the following batch.

```bash
curl https://api.anthropic.com/v1/skills \
    -H 'anthropic-version: 2026-10-21' \
    -H "Authorization: Bearer $ANTHROPIC_API_KEY"
```

With that single GET request Priya sees the first page of skills, and she can repeat the call with the token until `next_page` comes back as `null`.